Models Overview collects four kinds of information for every Claude model: the current model ID, the context window, the pricing, and comparative latency, meaning how the models compare with one another on speed. Since all Claude models appear together there, a developer can read these values side by side. The Claude Platform page is served from `https://platform.claude.com/docs/en/about-claude/models/overview.md`.